LZ Virtual Mail, the Claude Marketplace listing for LegalZoom Virtual Mail, includes tools for account, mailbox and reference information alongside those for individual mail items. Among them are `get_current_user`, `get_inbox_overview`, `get_field_reference`, `list_inboxes`, `list_folders`, `list_recipients`, `list_tags` and `ping`. LegalZoom Virtual Mail is a service that digitizes business and personal postal mail, and an account with it is required to use the listing in Claude.